**Watching a background workflow make progress**

A Claude Code dynamic workflow runs its agents in the background, but a Python program that started it can still see what is happening. Progress events keep arriving on the same asynchronous stream that carried the original prompt, and that stream remains open while the agents run. In the Python Agent SDK (version 0.2.90 and later, bundling a CLI compatible with workflows), that stream is the one returned by `query()`, so the loop that sent the prompt also receives the updates.

```python
async for msg in query(prompt=prompt, options=options):
    if isinstance(msg, TaskNotificationMessage):
        print(msg.status, msg.summary)
```